# Worked example: a Python desktop driver for Claude's computer use tool

The Claude Python SDK's computer toolset (beta) turns a subclass of `BetaAbstractComputerToolset20260801` into a tool for the tool runner, the helper that runs the agentic loop. The subclass, called a driver, has one method per tool. Here `display` is your own wrapper around the desktop, such as a VNC client or `xdotool`, and `ask_user()` is your function that asks a person.

```python
from anthropic import Anthropic
from anthropic.tools.computer import (
    BetaAbstractComputerToolset20260801,
    BetaScreenshotResult,
    BetaToolsetCallContext,
)
from anthropic.types.beta import (
    BetaComputerLeftClickInput,
    BetaComputerScreenshotInput,
    BetaComputerTypeInput,
)


class MyDesktop(BetaAbstractComputerToolset20260801):
    def __init__(self, display, **options):
        super().__init__(**options)
        self.display = display

    def screenshot(
        self, context: BetaToolsetCallContext, input: BetaComputerScreenshotInput
    ) -> BetaScreenshotResult:
        data = self.display.png_base64()
        return BetaScreenshotResult(data=data, media_type="image/png")

    def left_click(
        self, context: BetaToolsetCallContext, input: BetaComputerLeftClickInput
    ) -> None:
        self.display.click(input.coordinate, input.text)

    def type(
        self, context: BetaToolsetCallContext, input: BetaComputerTypeInput
    ) -> None:
        self.display.type(input.text)

    def close(self) -> None:
        super().close()
        self.display.close()


client = Anthropic()
with MyDesktop(
    display,
    confirm=lambda context: ask_user(f'Allow the "{context.member}" tool?'),
) as desktop:
    runner = client.beta.messages.tool_runner(
        model="claude-opus-5-6",
        max_tokens=1024,
        tools=[desktop],
        messages=[
            {"role": "user", "content": "Open the calculator and compute 17 * 23."}
        ],
    )
    for message in runner:
        print(message)
```

Each method receives a call context and a typed input. `screenshot` returns a base64 PNG, and the coordinates in later calls are pixel positions in that image. In `left_click`, `input.coordinate` is `[x, y]`, or `None` for a click at the cursor, and `input.text` names a modifier to hold, such as `"shift"`. The method returns nothing, and the result Claude reads is "Clicked."

The `confirm` argument is required here because the class implements `type`. Implementing `type`, `key`, or `hold_key` without it raises a configuration error in the constructor, unless `configs` turns those tools off.

`close()` calls `super().close()` before releasing the display, so that no call is still using the desktop. For a longer reference, the claude-quickstarts repository has a minimal, non-production VNC driver under `computer-toolset`.